**Rate-limit headroom**

Rate-limit headroom is the gap an application leaves between its Claude API traffic and its rate limits. It serves latency as well as reliability. A request that exceeds a limit gets a 429 error, and the retries that follow add time to the task. Without headroom, those 429 retries can become the tail, meaning the slowest tasks are slow because of retrying.